Where the browser returns, what access is requested, and what kind of response is wanted all get stated when an app calls `https://auth.claude.com/v1/oauth/par`, the pushed authorization request endpoint of Claude Platform OAuth (beta), for a billing connection. The return address is an exact match for a registered URI, 2,048 characters at most. The access is `billing:attribution`, alone or as `billing:attribution offline_access`, and the response kind is `code`. Sent with the client authentication parameters, these values fill `redirect_uri`, `scope` and `response_type`.